The Claude bash tool consumes tokens beyond the fixed cost of its definition. Claude requests a shell command, the application runs it, and the application sends back what happened in a `tool_result` block. Three kinds of material use additional tokens: command output from stdout and stderr, error messages, and large file contents. The total for a session depends on how much of this text is returned.